`tool_addition` is a block that sits in a mid-conversation system message on the Claude API. On September 22, 2026, the `inline-tools-2026-09-15` beta header allowed it to hold a tool's full definition:

```
tool: {"type": "tool_definition", "definition": {...}}
```

Defining a tool this way lets you add it, change its schema, or move a server tool to a newer version. The `tools` parameter stays unedited and the prompt cache is not invalidated. Adding and removing tools by reference fell under the same header.